**Worked example: using Anthropic's sales plugin with nothing connected**

Suppose a sales rep has installed the sales plugin from Anthropic's knowledge-work-plugins repository but has not linked a CRM, email, calendar or call recorder. Every skill in the plugin works without such connectors, so she can start anyway.

Before a customer meeting she describes it, and the plugin preps the call from that description. To research the account or draft outreach, it works from web search and the context that she provides.

When the meeting ends she runs:

```
/sales:call-summary
```

Naming the call would require a connected call recorder, so she pastes her notes; a transcript would serve as well. Back come a summary, a follow-up email draft, a team summary and proposed CRM updates. According to the plugin's README, nothing is sent or written to the CRM until she says so. With no CRM connected, updating it means receiving a checklist that she applies by hand. Booking the next meeting likewise yields a draft invite that she sends herself.

Ahead of a 1:1 with her manager, she uploads a pipeline export and types:

```
Write my forecast for this quarter
```

The `forecast` skill, which is meant for forecast calls and manager 1:1s, can read open opportunities or an uploaded export. Here it uses the export and writes the commit, best-case and pipeline story, plus what changed and where the risk lies. The same kind of upload supports a pipeline review.

In each unconnected case, the skill says plainly what it used and what it could not see.